**Q: I raised the effort setting on my Claude Opus 5.6 agent and the little status notes between tool calls got rarer. Is something broken?**

Probably not. Those notes are progress updates, which Claude Opus 5.6 writes as `thinking` blocks placed right before the tool call they introduce. It writes fewer of them at higher effort, so a quieter feed after raising effort is expected behavior. Each tool call has at most 1 update before it, and the model can skip any of them.

If you want to stay at the higher effort and still show activity, ask for updates in the system prompt. To read only update text on the Claude API, set `display: "updates"` and send the beta header `thinking-display-updates-2026-08-18`.